If you want a record of settings edits made while a Claude Code session is running, or you want to keep Claude Code from reloading a configuration file that just changed, you need a hook that fires on configuration file changes. That event is named `ConfigChange`. Its power to block stops at managed policy: for the `policy_settings` source, which covers the managed settings files, Claude Code ignores any blocking decision.